# Annotated Template: The Middle and End of a Hill-Climb Report

This skeleton covers four parts of the text report written after `/claude-api hillclimb` has finished iterating on a Claude-powered app against a fixed eval.

```markdown
## Rounds
| Round | Change (one line) | Train | Test | Guardrails (ratio to baseline) |

## Applied changes
- [REQUIRED] <change>: <one-sentence why from change.md>
- [TUNE] <change>: <one-sentence why from change.md>

## Still untried
- <concrete lever>

## Next workflow
<cost-optimize or latency-optimize, if relevant>
```

**Rounds.** Fill one row per round. Highlight a delta only when it clears noise, and grey out or drop the others.

**Applied changes.** List what is in the codebase right now. `[REQUIRED]` marks a fix for something broken, for instance a parameter that errors on the target model. `[TUNE]` marks a score-improving judgment call that the owner may sensibly refuse. With both tags present, the owner can take part of the diff. Each reason must explain why the change helps, and "reworded the system prompt" falls short of that.

**Still untried.** Name specific options unprompted: switching the judge to `claude-sonnet-5-6`, sharpening a tool description that remains vague, or re-tuning the prompt for an `effort=medium` setting. Ideas too large for the agreed target belong here as well.

**Next workflow.** Include this part when the run targeted neither cost nor latency and the owner still cares about one of them. Point to `/claude-api cost-optimize` or `/claude-api latency-optimize`. Their starting point is where money or time is spent, not which eval cases fail, and the existing eval serves as their check that quality is preserved.